**What a .NET developer needs before building an MCP chatbot client**

A developer who wants a terminal chatbot in C#, one that talks to Claude and connects to Model Context Protocol (MCP) servers, needs three things first. The .NET version must be 10.0 or later. The computer can run macOS, Linux or Windows. An Anthropic API key, obtained from the Claude Console, gives the chatbot access to Claude. With these in place, the developer can follow the MCP tutorial for C#, which builds a console project named QuickstartClient.